Anthropic has flagged a message for Tomás's organization to look at, and Tomás, who moderates a writing app, needs to see both what was asked and what came back before he judges it. The Get Review Item endpoint in the Claude Platform's beta Compliance API returns a message that Anthropic flagged for the organization to review, including its request and response:

```
GET /v1/compliance/review/items/{item_id}
```

He puts the item's ID in place of `{item_id}`. One condition affects the request: if the message was recorded with a user profile, he sends that profile's ID in the `anthropic-user-profile-id` header. With both the request and the response in front of him, he can read the full exchange that was flagged.